**Weakness identifiers in the Claude Security plugin for Claude Code**

The Claude Security plugin for Claude Code puts a team of agents to work as security researchers on a codebase. The agents map the architecture, build a threat model, hunt across every component and independently verify each finding before it reaches the report. The plugin is the in-session version of Claude Security, Anthropic's hosted product for vulnerability detection and patching, and it is published in the GitHub repository anthropics/claude-plugins-official.

Part of the data that the plugin carries was not written by Anthropic. It comes from the Common Weakness Enumeration, abbreviated CWE, a catalog published by The MITRE Corporation at https://cwe.mitre.org/. The plugin's third-party notices, kept in the file `plugins/claude-security/NOTICE.md`, name the catalog release from which the data is derived as Version 4.20, and they state that it is used under the CWE Terms of Use.

The borrowed material relates to one view of the catalog. That view is numbered CWE-1003 and is titled "Weaknesses for Simplified Mapping of Published Vulnerabilities". The plugin maps CWE identifiers to entries of this view, and it also carries the titles of those entries.

Ownership of the name and the content stays with the publisher. CWE is a trademark of The MITRE Corporation, and the heading in the notices writes it as CWE™. The notices also reproduce MITRE's copyright designation, which reads "Copyright © 2006–2026, The MITRE Corporation."